`/history` is an Abo Fles plugin command that prints one line per agent of the current session, followed by a totals line. Each line carries the time, side (the agent's role, such as Analyse or Verify), status, confidence, model and effort, tokens, dollars and amount saved. The Claude marketplace listing describes it as the pane's Agents card as text.

```
/history
```